A Message Batch on Claude's Message Batches API can contain at most 100,000 batch requests, where a batch request is one part of the batch. The Start, Build, and Scale tiers all have this same maximum. It differs in that respect from the API's requests per minute limit and its processing queue limit, both of which increase from one usage tier to the next.